**Q: I work in support and often relay customer complaints to engineering in Slack. What happens if I report one where @Claude has the claude-tag-oncall plugin?**

Your report goes through ticket triage, part of the plugin's `incident-investigate` skill, which runs in the monitoring channel or wherever it is asked. Claude looks for the root cause in that customer's own failing case. It explains what went wrong in plain language that you can pass on. It drafts the customer-facing reply, the fix, or both, for a person to review and send. Claude then follows the thread to closure, nudging it when it goes quiet, and closes the loop with you as the reporter once the fix is verified.